Two callers can both hold the `org:admin` scope and still have different permissions on the Claude Admin API's Workload Identity Federation endpoints. The difference comes from how each OAuth bearer token was obtained and whom it represents. When an admin signs in at a terminal, the token acts as that user. When a workload authenticates through federation, the result acts as a service account and is shut out of some operations. That second credential is called a federated token.